An engineering lead who can consult her company's outside lawyer is surprised that a legal plugin asks about her role before anything about patents or marks. In the ip-legal plugin from Anthropic's claude-for-legal repository, Part 0 of the cold-start interview asks who will be using it day to day and offers four options: (1) lawyer or legal professional, such as an attorney, paralegal, legal ops or IP specialist under attorney oversight; (2) registered patent agent; (3) non-lawyer with attorney access; (4) non-lawyer without regular attorney access. She fits option 3. The answer matters because it feeds the work-product header on every clearance memo, cease-and-desist (C&D) draft and portfolio memo, and for registered patent agents it drives a narrower privilege header on USPTO matters only. The Part 0 questions shape how the plugin works, not what it can do.